**Q: My product already has email login. I also run a connector in Claude. What would I gain from letting people use their Claude account too?**

Sign in with Claude (in beta) helps in three ways. First, it brings in new users: people can sign up from inside Claude when they add a connector that has a Verified listing. Second, it reduces drop-off during sign-up, because a newcomer uses a Claude account instead of creating a separate login for your product. Third, you get one login everywhere, since the same account works whether the person arrives through your connector or through your app or website.

The in-Claude sign-up benefit is tied to the Verified listing, so check your connector's status.